If your network can't accept inbound traffic from Anthropic's IP addresses, Claude can still use a Model Context Protocol (MCP) server that you host there. What you need is a link whose connections are opened from within your network. Anthropic provides this as MCP tunnels, which Claude Enterprise organizations can use and which Claude Platform developers can request as a research preview.